**Launch review: a shopping assistant that starts showing Claude's output**

**Reviewer:** What does the assistant do now, and what does the release change?

**Developer:** Shoppers ask in their own words and see only listings from our catalog. The release shows text written by Claude next to the listings and accepts file uploads.

**Reviewer:** Then we have to classify the offering again before making either change. On Claude Platform, a promptable offering takes open-ended instructions from end customers, meaning our own customers, and gives open-ended output. A non-promptable one reliably limits instructions, output, or both. Showing Claude's output where we used to show only our own data calls for reclassification, and so does accepting a new kind of content such as links or uploads. The other triggers are adding a chat box, a custom instructions field, or an API, and letting people edit or extend a result by prompting.

**Developer:** What do we check?

**Reviewer:** Today we are non-promptable because output is limited: end customers get only what the product allows, as with catalog listings or answers about someone's own bookings. Output is open-ended if they can get Claude to produce almost anything, such as code, essays, or a video of any scene.

**Developer:** I can't tell which side the new design falls on.

**Reviewer:** In that case we contact our Anthropic account team before going live. We explain what shoppers can enter, what they see, and how we enforce the limit, and we treat the offering as promptable until they reply.